Misuse monitoring, a requirement for Constrained Offerings in the Anthropic Cyber Defender Program Requirements (version 1.0, effective November 16, 2026), includes three logging and oversight duties. The customer logs each Program Model invocation in a way that is attributable to both the relevant Approved End Customer and the individual user. It retains those logs for at least 90 days. It also monitors the Constrained Offering for misuse continuously.